**I get that an MCP tool's error message should give Claude a next step, but half the time I have no idea what that step should be. Any trick?**

Ask who can fix the problem. Three answers are common, shown here for a room-booking MCP server:

1. **Claude can.** It sent hour 2 when the tool expects 14: "Rooms can't be booked at 2 a.m. Use a 24-hour clock, such as 14 for 2 p.m."
2. **The person using Claude must decide.** The requested day is a holiday: "The office is closed on January 1. Ask the staff member to choose another day."
3. **Neither can.** The API is down: "The booking API isn't responding. Tell the staff member to try again later."